Two engineers at a bicycle retailer each want to move a Claude API feature to a cheaper model, and each says quality is covered. One points to an eval (a scored check of outputs) written for the live sizing chat, though his change touches the overnight catalog rewrite. The other, whose repair-tips feature has no automated checks, reads some answers by hand.

Neither change is cleared. Model choice is a tradeoff lever, like budgets, effort and multi-model architectures: it exchanges cost for intelligence.

An eval validates only the traffic class, or distinct workload, that it covers. The chat eval says nothing about the overnight job, so a tradeoff there is marked "needs an eval before applying".

Manual review has a narrower role. When it is the only check, it gates free wins such as prompt caching, and it never clears a tradeoff.